**Two passes over session history**

In a session's history, a tool call can appear together with its result, so a client should learn about all results before it acts on any call. A Python client for Claude Managed Agents async tools makes one pass to note results, then a second to handle events, continuing into the live stream. History is required because the stream carries nothing older than the connection. The order is `client.beta.sessions.events.stream(session.id)` first, then `client.beta.sessions.events.list(session.id)` filtered to events with `processed_at`. Duplicates are dropped through a `seen` set of event IDs.

```python
if event.id in seen:
    return False  # already handled
seen.add(event.id)
```